**Q: I saw something called Vanguard Advisor Tools on claude.com. What is it?**

Vanguard Advisor Tools is a connector listed in the Claude marketplace, and its tagline reads "Access Vanguard models data and content from Claude." A connector here is an add-on that brings an outside provider's data into Claude, and this one brings in Vanguard's model portfolio data. The marketplace page has an "Add to Claude" link for adding it.

The listing describes the connector as read-only and limited to publicly available US model data. It names advisors as the people who would use it to research and compare solutions, and it shows a single tool, `get_model_portfolios`.